The Covered Models designation includes Claude Fable 5.2 and Claude Mythos 5.2, and both require 30-day data retention. On the Claude API, a request fails when it comes from an organization or workspace that lacks this retention. Legacy zero data retention (Legacy ZDR) arrangements exclude the two models unless Anthropic expressly authorizes their use. An organization on Legacy ZDR should either contact its Anthropic account team or configure retention for individual workspaces.